**How an MCP server's HTML ends up in a sandboxed frame**

The interface of an MCP App appears in a sandboxed frame, and its HTML gets there through a fetch made by the host. The fetch targets a resource on the MCP server, one with a `ui://` URI such as `ui://quickstart/dice`. This sequence starts with a tool call, provided the host supports MCP Apps. To learn which resource to request, the host looks at one piece of the called tool's metadata: the `_meta.ui.resourceUri` field.